When Claude files an Asana task or reads project status from a Claude Tag channel, the requests go to Asana's HTTP API. No MCP server handles them, and no member's personal claude.ai connector is involved. The piece making those HTTP API calls possible is the Asana connector in Claude Tag, which holds a credential belonging to Claude and has `app.asana.com` preset as its allowed website.